Fable, Opus, Sonnet, and Haiku are the Claude model families that can drive a desktop on Claude Platform on AWS, and the Mythos family is absent from the list. Beta status applies to Haiku 4.5, Sonnet 4.6, and Opus 4.5, 4.6, and 4.7. Available status applies to Haiku 5.5; Sonnet 5, 5.5, and 5.6; Opus 4.8, 5, 5.5, and 5.6; and Fable 5, 5.1, and 5.2. Each of these models gets that ability from the computer use tool in the Messages API.